**launch-watcher in claude-for-legal: which model, which tools, how do I trigger it?**

The launch-watcher agent in the claude-for-legal product-legal plugin declares its model and tools in its frontmatter:

```yaml
model: sonnet
tools: ["Read", "Write", "mcp__jira__*", "mcp__linear__*", "mcp__*__slack_send_message"]
```

That gives it file reading and writing, the Jira and Linear MCP tools for the launch tracker, and a Slack message-sending tool. Its description lists three trigger phrases: "what launches are coming", "what should I know about" and "launch radar". It can also be invoked on a schedule. The definition lives in `product-legal/agents/launch-watcher.md`.